CLAUDE.md files and auto memory are the two mechanisms Claude Code uses to carry knowledge from one session to the next. They exist because each Claude Code session begins with a fresh context window. A CLAUDE.md file contains instructions that you write to give Claude persistent context. Auto memory consists of notes that Claude writes for itself, drawing on the corrections you give it and the preferences you express.